`general-purpose` is the name of the built-in subagent in the Claude Agent SDK. A subagent is a separate agent instance that handles a focused subtask for the main agent, and this one requires no setup: the developer writes no entry in the `agents` parameter of `query()` and no markdown file in `.claude/agents/`. Claude can invoke `general-purpose` at any time, and it does so through the Agent tool.